**My understanding is that documents mode in /chronology is useless unless we have an eDiscovery connector set up. True?**

That is mistaken, since the connector is only one of three kinds of input. In `--documents` mode, Step 1 of the claude-for-legal `/chronology` skill starts with a production export or Bates set: you point at the production directory or a manifest, and it is read by Bates range and date. If an MCP connector is available for Everlaw, Relativity, DISCO or Aurora, Claude pulls from it by custodian and date range. Raw custodial mailboxes or drive exports are read too when you provide them. The skill also tells Claude to prompt you if coverage looks thin for a key custodian or date range.